Someone who keeps observability data in a honeycomb.io account, whether it arrived through OpenTelemetry or through one of dozens of other sources, can have Claude query and explore it. SLOs are covered as well as the observability data itself. The piece that makes this possible appears in the Claude marketplace under the name Honeycomb, a connector offered with an "Add to Claude" button.